A freelance science writer is drafting an article about battery recycling and wants Claude to look things up online and read pages without the clutter around the main text. She browses the Claude marketplace for something that adds both abilities and finds Keenable. Keenable is a plugin whose listing describes it as providing web search and clean page extraction through Keenable's hosted MCP server, meaning a server that Keenable runs itself. The plugin also bundles skills for two kinds of work: everyday web research, and multi-source research that comes back with citations. Both fit her article, since some questions need a quick lookup and others need several sources compared. She installs it from its marketplace page with the "Add to Claude" button.